# Permission modes in Claude Code

Claude Code is an AI coding agent that edits files and runs commands in a codebase. A permission mode is the setting that decides how much of that work Claude may do before it stops to ask. The choice is not permanent: pressing **Shift+Tab** cycles through the modes, so a developer can be cautious for one task and permissive for the next.

Three modes get the most use. Claude Code has others, so the table below is not the complete list.

| Mode | What Claude does |
| --- | --- |
| plan | Proposes the change and waits for approval before anything changes |
| default | Asks before risky edits or risky commands |
| acceptEdits | Makes file edits and runs common filesystem Bash commands without asking, and still checks before other shell commands |

**default** ties the permission request to risk. When an edit or a command is risky, Claude asks first.

**acceptEdits** removes the prompts for two kinds of action. The first is editing files. The second is common filesystem commands such as `mkdir`, `mv` and `cp`. The mode is not blanket permission for the shell, because Claude still checks before it runs any other shell command.

**plan** puts review ahead of action. To enter it, press Shift+Tab until "plan" appears, then describe the change you want. Claude answers with a full proposal while every file is still untouched, and nothing changes until you approve.

Read in the order plan, default, acceptEdits, the three modes run from "look but don't touch" toward "just do it", and the same keystroke moves between them.